To see an RBAC Group's members from the command line, set `RBAC_GROUP_ID` to the group's ID and `ANTHROPIC_API_KEY` to the API key, then run:

```bash
curl https://api.anthropic.com/v1/organizations/rbac_groups/$RBAC_GROUP_ID/members \
  -H "Authorization: Bearer $ANTHROPIC_API_KEY" \
  -H 'anthropic-version: 2026-10-21'
```

The key travels in the `Authorization` header after the word `Bearer`. This curl command calls the Claude API's List RBAC Group Members endpoint, which is unavailable to organizations that are not on Claude Enterprise.